Omitting thinking under the Claude API's preserved thinking, where replayed `thinking` blocks are verified, is subject to two constraints beyond the choice of where to trim. First, thinking blocks that follow one another in a turn with no other block between them are checked together, so a client leaves out all of them or none. The migration diff script `prefix_diff.py` does not test for this. Second, an assistant turn whose `tool_use` is still waiting for its `tool_result` should be sent with its thinking intact.